To keep a self-hosted Claude Managed Agents server able to start after a change of provider, clean up its settings beforehand. Consider an operator who wants to disable streaming and therefore has to move from the current provider to `gateway`. Anything that the new provider doesn't accept has to be deleted before the move, or startup fails. A setting to look for in that cleanup is `inference.model_fallback`.